At a game studio, Claude reads bug reports from an internal tracker. A manager with the Owner role just uploaded a second signing authority's certificate, may have picked the wrong attachment, and offers to clear the whole list and start over.

Clearing the list is risky. On an MCP tunnel in Claude Enterprise with your own certificates, revoking a certificate authority (CA) that is in use makes requests fail. The right check is narrower. The developer prints the SHA-256 fingerprint with OpenSSL 3 from the directory that holds `ca.crt`:

```bash
openssl x509 -in ca.crt -noout -fingerprint -sha256 | cut -d= -f2 | tr -d : | tr A-F a-f
```

The Owner copies the full fingerprint from the row just added on the tunnel's page, and the two values are compared. If they differ, the Owner revokes only that new row and adds `ca.crt` again, leaving every other row alone.